# How to Create a Project's First CLAUDE.md with /init

A `CLAUDE.md` file is the plain markdown briefing that Claude Code reads on its own at the start of each session in a directory. The `/init` command produces a first version, and the whole process takes about five minutes.

1. **Run the command.** Open Claude Code in the project and type:

   ```
   /init
   ```

   Claude explores the codebase and drafts a `CLAUDE.md` with build commands, test commands, an overview of the structure and whatever conventions it detects.

2. **Check the draft for errors.** Remove anything inaccurate. Look hardest at the commands for building, testing, linting and running locally, because Claude will execute them.

3. **Fill in what is missing.** A good file covers these areas:
   - conventions for naming, error handling and file layout, plus "we use X, not Y" decisions
   - the architecture in about three sentences: the major pieces and how they communicate
   - hard constraints, such as "all API routes need auth middleware" or "never write to the production database from tests"
   - known gotchas, meaning the problems every new engineer trips on

4. **Trim it.** Aim for fewer than roughly 200 lines. Every line sits in Claude's context on every request, so each one has to be worth its cost.

5. **Commit it.** The file at `<repo-root>/CLAUDE.md` is the main one, holding the project's architecture, conventions and commands, and most teams need no other. Putting it in git shares it with the whole team.

From the next session on, there is nothing to attach and nothing to cite in a prompt. Claude Code picks the file up automatically each time a session begins there.